A packaging lead at a drug company has been told that nobody at the clinic should be able to tell the real tablets from the dummy ones. She needs the study plan to say who is kept unaware and what goes on the bottles. For a blinded trial, Anthropic's clinical-trial-protocol skill in the anthropics/healthcare repository has Claude describe blinding methods in protocol Section 6.4. It states who is blinded, among participants, investigators, outcome assessors and data analysts. It explains how blinding is achieved, for example through a matching placebo of identical appearance, identical packaging and masked labeling. The blinded labels carry the study ID and the randomization number. Administration procedures are identical for all arms, meaning all treatment groups, and the protocol includes procedures to maintain blinding throughout the study.